**Fields of `cost`: `amount`, `list_amount`, `currency`, `requests`**

`cost` is the metrics object on each row returned by `GET /v1/organizations/analytics/cost`, an endpoint of the Claude Platform Usage and Cost Analytics API (beta). It holds four fields:

- `amount`: the cost after discounts and before any credits are applied.
- `list_amount`: the cost at list prices.
- `currency`: always `"USD"`.
- `requests`: the request count, which is `null` on every row when grouping by `cost_type` or `token_type`.